**Glue code between Claude and a test browser**

A quality assurance engineer at a ticketing site already runs browsers on her own machines for checkout tests. She wants Claude to explore the purchase flow, and she has begun sketching a TypeScript layer to connect Claude's tool to those browsers.

Before writing it, she should look at the browser and computer use SDK toolsets. These are classes in the Anthropic Python and TypeScript SDKs. Their job is to connect the browser use tool (which lets Claude navigate, read, and interact with webpages) or the computer use tool (screenshot, mouse, and keyboard control of a desktop) to an environment. The environment is not included: you supply the browser or the desktop. In her case, the TypeScript SDK provides the connecting class for the browser use tool, and her existing test browser is what it connects to.